Choosing which Model Context Protocol (MCP) resource to include in a prompt is done from an autocomplete list in the CLI application built during the Claude Academy course "Introduction to Model Context Protocol". That list displays the resources that are available, and the arrow keys and space are the controls for selecting one. What brings the list up is the "@" character, typed ahead of a resource name.